The `read:members` scope covers all three custom-role reads in the Claude Enterprise Admin API: listing roles, getting one role, and listing a role's permissions. An organization-level key is enough for these calls, and the role catalog that comes back belongs to that organization. An Enterprise Admin API key with the read-only `read:org_audit` scope can also call these `GET` endpoints.